`/ship` and `/steward` are Claude Code commands that you run in your local clone of the repository. Their version requirements are:

- Claude Code v2.1.333 or later for GitHub
- Claude Code v2.1.348 or later for GitLab, Bitbucket, and Azure DevOps
- git 2.38 or later

On native Windows, a watch, which is Claude's ongoing checking and fixing of the pull request, needs Git for Windows and Claude Code v2.1.339 or later.